**Sharpening grading criteria without a new agent version**

Tightening an agent's grading criteria should not force a version bump. Agents in Claude Managed Agents are versioned, and the `system` prompt is part of the agent, so criteria stored there could change only through an update. Criteria carried by the kickoff that starts each session can be rewritten at no such cost. For this reason the launch-your-agent skill keeps the Outcome rubric in the kickoff rather than the system prompt.